**Q: I'm new to the Claude Security GitHub Action. Where does the report end up, and how does it refer to my files?**

The plugin's ci-review skill, which the Action runs, puts the report directory at the absolute path `<reports>/CLAUDE-SECURITY-<ts>`. Here `<reports>` is the folder that the probe file, `.git/claude-security-probe.json`, names under `reports`. That location replaces the start folder that the plugin's recipes would otherwise use.

The report's prose follows a different rule from the directory itself. The job shows that prose to people, either in the review or on the job summary, so the skill allows no absolute path of the machine in it. Each file is named from the repository root.